**"Remove Anthropic's access": the final retirement step**

Removing Anthropic's access is the last step in retiring a customer-owned Amazon S3 bucket from Enterprise Frontier Safeguards (EFS, beta) on Claude Platform. It consists of removing the bucket's IAM roles, using whichever tool created them: CloudFormation, Terraform, or your own tooling. With your own tooling, you delete that bucket's roles yourself. Start only when the storage destination's delete has finished, or when your Anthropic account team tells you to.